**Three variables to clear and one to export**

`ANTHROPIC_BASE_URL`, `ANTHROPIC_API_KEY` and `ANTHROPIC_AUTH_TOKEN` are passed by Compose to a self-hosted Claude Managed Agents server when they are set in the terminal, and the server uses them for model calls. Clear them in the terminal where you run the upgrade's Compose commands:

```bash
unset ANTHROPIC_BASE_URL ANTHROPIC_API_KEY ANTHROPIC_AUTH_TOKEN
```

In the same terminal, export `COMPOSE_PROJECT_NAME` if the stack has a custom project name.